**We're moving a Claude-calling service from a virtual machine into Kubernetes. Does our SPIRE-based login survive the move?**

It depends on whether SPIRE Agent runs at the destination. SPIRE-based Workload Identity Federation (WIF) to the Claude API applies wherever SPIRE Agent runs, which covers Kubernetes pods, virtual machines and bare-metal hosts. If the cluster runs SPIRE, the pod can use the same approach as the VM: fetch a JWT-SVID (its SPIFFE identity as a signed JWT) and present it to Anthropic's token-exchange endpoint.

For a cluster without SPIRE, there is a separate route. WIF with Kubernetes authenticates workloads with the cluster's native projected service-account tokens instead of JWT-SVIDs.